**Q: I always mix up cash flow signs. In Anthropic's 3-statement-model skill, a rise in receivables is negative and a rise in payables is positive. Do I have that the right way round?**

You do. The sign conventions in the 3-statement-model skill, from Anthropic's financial-services repository, treat an increase in accounts receivable as negative in operating cash flow because it is a use of cash. An increase in accounts payable is positive because it is a source of cash. In the same operating block, depreciation and amortization (D&A) and stock-based compensation (SBC) are positive add-backs. Capital expenditure (CapEx) is negative in investing cash flow. In financing cash flow, debt issuance is positive, while debt repayments and dividends are both negative.